**`expires_in` after an Okta token exchange**

`expires_in` is one of two values that Anthropic returns when a Workload Identity Federation (WIF) exchange succeeds. WIF lets a workload trade a JWT from an identity provider, here Okta, for a short-lived Claude API access token. The number in `expires_in` is a count of seconds. It arrives alongside `access_token`, which holds the Anthropic credential and starts with `sk-ant-oat01-`. Seeing both in the response verifies that the Okta setup works.